**Browsing only connectors that show an app in the chat (claude.ai and desktop)**

Someone using claude.ai on the web or the Claude desktop app may want to skip past ordinary directory entries and see just the connectors that can put a clickable app, such as a project board, into the conversation. Those are interactive connectors, and the Connectors directory gathers them in one place. The address is https://claude.ai/directory/in-chat-ui, and the list is named **In-chat UI**.